**Compaction in the Claude API fires one way only, right? I've handled that case and want to ship.**

There is more than one way for Compaction to be triggered, so handling a single case may leave gaps. Go through every trigger, then check your trigger config, which is the part of the setup that concerns triggering. Two conditions also apply before shipping. Compaction has a set of supported models, so confirm that the model you call is one of them, and it uses beta headers, so confirm that your requests send what is required. If your app streams responses, you can keep doing so: Compaction can be combined with streaming, and that combination deserves its own test.